Which environments in Claude Managed Agents constrain an agent's searches and page fetches? Only those with `limited` networking do, and they do it through the host list `allowed_hosts`. Under `unrestricted` networking the environment imposes no host limit on these calls, and the same is true when the environment is self-hosted. The explanation is where the calls execute: Anthropic's servers run `web_search` and `web_fetch` in every environment type, including the self-hosted one where the developer's own worker runs the file and bash tools.